**Version control hosts in the default allowlist for Claude Code cloud environments**

The version control group of the default allowed domains covers three services. GitHub entries include github.com, api.github.com, raw.githubusercontent.com, codeload.github.com, gist.github.com and npm.pkg.github.com. GitLab entries include gitlab.com and registry.gitlab.com, and Bitbucket entries include bitbucket.org and api.bitbucket.org. Claude Code cloud sessions can reach these hosts when the environment has **Limited** network access with **Allow package managers** checked. An organization under the unified HIPAA configuration should check that configuration's network rules.